A teacher retraining as a developer copies the document search code from an online lesson, runs it, and finds that the report it tries to open isn't on his machine. He also can't locate a ready-made notebook.

He is following the retrieval-augmented generation (RAG) implementation lesson in the Claude Academy course "Building with the Claude API". The lesson searches `report.md`, a fictional sample report packaged as `report.zip` under Downloads at the end of the lesson. He should download `report.zip`, unzip it, and put `report.md` in the same folder as his code, where this Python snippet reads it:

```python
with open("./report.md", "r") as f:
    text = f.read()
```

The course's notebooks aren't available on Claude Academy, so the download contains the sample report for use with his own code.